A network administrator at a freight company hears that a colleague wants Claude to click through the dispatch software. His first question is practical: which remote connection will Claude need in order to log in to that machine and move the mouse?

With computer use through the Messages API, Claude makes no such connection. Computer use is the feature that lets Claude operate desktop software by viewing screenshots and choosing clicks and typing, but Claude never connects to the desktop itself. All it produces is a response containing tool calls, which are requests for actions. The colleague's own program, the one that calls the Messages API, reads each tool call, carries out the action on the desktop and sends the result back. The connection to the desktop therefore belongs to the company's program, and that program is what the administrator needs to plan for.